**What the on-demand compaction beta covers**

On-demand compaction, enabled by the Claude API beta `compact-2026-09-04`, serves two schemes: background compaction and keep-tail compaction, which retains recent turns after a summary. For both it supplies an append-only form, meaning the client does not rewrite what it has already sent. That property matters on models with preserved thinking, such as Claude Fable 5.1 and Claude Mythos 5.2, where edits to earlier turns invalidate later thinking blocks. Support varies by model and platform, so confirm availability before building on it.